Bringing Claude into a discussion on a Claude Code artifact (an interactive page published to claude.ai) means activating the comment thread. There are two ways to do it from the page itself: write `@claude` in your comment, or select the **Send to Claude** checkbox before you send it. Either one requires edit access, so a person who can't edit the artifact has no way to send Claude a comment. Comment support begins with Claude Code v2.1.221.